**Is there a scope I can add to a Compliance Access Key so it can edit marketplace settings or approve connector requests?**

No. Writes of that kind call for a different credential, an Enterprise Admin API key. A Compliance Access Key with `read:compliance_org_data` only reads plugins and connector requests, and only while the Compliance API is on.

In the Admin API's Plugins API, the Enterprise Admin API key needs `write:plugins` to create, change or delete plugins, or to change installation settings or a marketplace's settings.

In the Connectors API, it needs the write scope for connector requests to approve or deny a request, or to set or remove a block. That API is in beta for Claude Enterprise, isn't offered to organizations with HIPAA readiness enabled, and requires `anthropic-beta: ce-connectors-2026-09-16` on every request.